Reddit MCP Buddy, a plugin for using Reddit in Claude Desktop, can browse any subreddit (an individual Reddit community). Its Claude marketplace listing names four sorting options for this browsing: hot, new, top and rising. The plugin can also search Reddit content across all communities, so a search is not confined to one subreddit.